Speed, consistency and scale are the three advantages said to be open to organizations that master multi-stage, cross-functional AI agent deployments, and simple automation is said to be unable to provide them. The reasoning is that orchestrating whole processes differs fundamentally from automating individual tasks, both as a use case and in the value it offers. This argument is made in Anthropic's 2026 State of AI Agents Report.